**Q: Our team works through the big cloud providers. I recall that Claude Sonnet 4's 1M token context came to both Amazon Bedrock and Vertex AI, not only Anthropic's own platform. Do I have that right?**

A: Yes. Alongside the native public beta on the Claude Developer Platform, long context support for Claude Sonnet 4, meaning up to 1 million tokens of context, was made available in public beta in Amazon Bedrock and on Google Cloud's Vertex AI. Anthropic's announcement of the feature was dated August 12, 2025, and an update dated August 26, 2025 announced that it was now available on Vertex AI.